**Q: Can I use an iOS simulator in Claude Code Desktop myself while keeping Claude off it?**

A: Yes. Click **Attach simulator** in the iOS Simulator pane, then decline on the permission screen. If you see **Always allow**, click **Cancel** beside it. If you see **Continue**, click it, then click **Cancel** in the dialog that follows. The device attaches and works for your own taps, and Claude's access stays off at least until you restart the desktop app. After a restart, Claude might use the device without asking in Bypass permissions mode.

The pane is in public beta on macOS, on Pro, Max, Ultra, Team, and Enterprise plans, except with third-party providers or in Enterprise organizations with a HIPAA configuration enabled.